**Q: Incidents drag on, and an hour later someone always asks for the same graph updated. Does claude-tag-oncall plan for that, or does Claude start from nothing each time?**

It plans for it. One of the rules for every chart in the charts reference of Anthropic's claude-tag-oncall plugin tells Claude to save the data tables and the render script beside the PNG image it produced. A scratch directory is fine as the location. The stated purpose is to make a "re-render to now" cheap later in the incident, since the script that drew the figure and the tables behind it are already there. The rule covers time charts, volume graphs and ingress/egress graphs alike.